**I'm scoping a client wrapper for Anthropic's Tunnels API. How many endpoints do I need to cover, and do any of them work without the beta header?**

The Tunnels API reference documents ten endpoints, and none is exempt from the header. Six deal with tunnels: create, get, list, archive, reveal token and rotate token. The other four deal with tunnel certificates: create, get, list and archive. All ten are in research preview and require `anthropic-beta: mcp-tunnels-2026-06-22`, so a wrapper can attach that header to every request. The API may change without a deprecation period.

```
POST /v1/tunnels
GET  /v1/tunnels/{tunnel_id}
GET  /v1/tunnels
POST /v1/tunnels/{tunnel_id}/archive
POST /v1/tunnels/{tunnel_id}/reveal_token
POST /v1/tunnels/{tunnel_id}/rotate_token
POST /v1/tunnels/{tunnel_id}/certificates
GET  /v1/tunnels/{tunnel_id}/certificates/{certificate_id}
GET  /v1/tunnels/{tunnel_id}/certificates
POST /v1/tunnels/{tunnel_id}/certificates/{certificate_id}/archive
```